Finding an `anthropic_access` entry in the Activity Feed of the Claude Platform Compliance API settles one question and raises another. It settles that a person at Anthropic viewed your data, which is what Access Transparency records. The open question is why the access took place, and the answer comes from matching the event's reason against the reason codes.